**Q: Will the Claude Security config audit edit my working tree?**

No. Under the Configuration Interaction Audit (stage 3 of the attack-surface-analysis skill in the Claude Security plugin for Claude Code), the user's checkout is never edited. Claude is instructed to deliver each fix as a patch file in the stage's `fixes/` directory and to report it as unverified. There is a separate rule for findings that have not been confirmed, meaning a clean validation agent has not confirmed them: if Claude writes a fix for one of those, the file takes the prefix that the skill's SKILL.md gives, and that fix is counted nowhere in the results.